**Keeping context across turns with Claude on Amazon Bedrock**

*Q: How do I make Claude on Bedrock keep context between turns?*

Your code has two jobs. First, maintain a list of every message in the conversation yourself. Second, send that entire list with each follow-up request instead of sending only the newest question.

Both steps are necessary because neither Amazon Bedrock nor Claude stores messages, and each API call stands alone. The list in your application is the only record of the conversation that Claude can draw on. If a person asks "What's 1+1?", gets an answer, and then asks "And 3 more?", the second request has to carry the first question, Claude's answer and the new question together.